**For an 8 PM daily job I wrote `"20 0 * * *"`, hour first. Correct for a Claude deployment?**

The first two fields are swapped. The `expression` in the `schedule` of a Claude Managed Agents scheduled deployment (beta) is standard POSIX cron, and its five fields run in this order:

```
minute hour day-of-month month day-of-week
```

Minute comes first, so your string means minute 20 of hour 0, which is twenty past midnight. For 8:00 PM every day, write `"0 20 * * *"`: minute 0, hour 20, and any day of the month, month and day of the week. The time is read in the schedule's `timezone`. If you'd rather not assemble the string by hand, the Claude Console can both generate cron expressions and validate them.